**Worked example: running ultrareview on a checkout built from a fetch**

A developer wants Claude Code's cloud review, ultrareview, on code obtained this way:

```bash
git init
git fetch <url>
git checkout FETCH_HEAD
```

The checkout has commits, but HEAD is detached (it points at a commit and not at a branch) and the repository has no refs. Running `/code-review ultra` produces a refusal before any cloud session starts:

```text
Your checkout has no branches (detached HEAD only), which cloud review can't bundle. Create one first — `git checkout -b <name>` — then rerun /code-review ultra.
```

The reason lies in the upload. Claude Code sends the repository to ultrareview as a git bundle, and it can't build a bundle from a repository without branches or other refs. The `claude ultrareview` subcommand refuses the same checkout. Versions of Claude Code before v2.1.221 behaved differently: they attempted to review every tracked file in such a checkout, and the upload failed.

The developer creates a branch at the current commit:

```bash
git checkout -b review-target
```

and then runs `/code-review ultra` again.

The new branch can matter a second time. Ultrareview normally diffs your branch against a base branch, which needs a commit that both share. If no such commit exists, Claude Code falls back to reviewing every tracked file only when the clone has at least one branch and Claude Code can verify that the clone is complete. When it can't verify completeness, or can't diff every tracked file in the repository, the developer sees a `Could not find merge-base` refusal instead.